The Admin API on Claude Platform is a programmatic interface for running an organization. It covers the organization's members, workspaces, invites and API keys, all of which an administrator would otherwise handle by hand in the Claude Console. Teams commonly use it to automate onboarding and offboarding, to manage who has access to workspaces, and to audit API keys. Both Claude Console organizations and Claude Enterprise organizations can use the Admin API.